**Q: I always end my daily reports at 23:59:59 so they don't spill into the next day. How does the Claude API's analytics cost endpoint treat that timestamp?**

On the beta Get Cost By Dimension endpoint, `GET /v1/organizations/analytics/cost`, a timestamp in the last second of a minute counts as the start of the next minute. The rule applies to both `starting_at` and `ending_at`. An `ending_at` of `2026-03-01T23:59:59Z` is therefore treated as `2026-03-02T00:00:00Z`.

Because `ending_at` is exclusive, you can simply pass the next midnight and skip the 23:59:59 habit. Watch `starting_at` as well: a value of `2026-03-01T09:14:59Z` starts the range at 09:15:00.